**Our workspace's allowed geographies are about to be narrowed. I figure the Claude Managed Agents sessions already in flight get to finish under the old rules. Correct?**

No. Pins are never grandfathered, because workspaces rely on them for compliance. A pin is the `inference_geo` value in an agent's `model` object, and it is checked against the workspace's `allowed_inference_geos` allowlist on every turn as well as at session create.

If the allowlist narrows so that the agent's pin is no longer allowed, two things follow: new sessions can't be created from the agent, and running sessions refuse further turns. For example, if an agent is pinned to `"global"` and the workspace stops allowing `"global"`, its running sessions refuse further turns. A session's pin is fixed for its lifetime, so you can't switch it mid-session to an allowed value.